Two months after her team began letting Claude draft specs, Wen's manager at a property-listing startup asks whether it is any faster. She had planned to survey the product owners for their impressions.

Claude Academy's AI-native SDLC playbook gives a number she can take from the repository instead. The leading indicator for its requirements and design play is the elapsed time between two commits for the same change. The first is the commit of intent.md, the file recording what was asked for. The second is the commit of spec.md, the requirements and design spec that Claude produces from it.

Wen needs only those two Git timestamps per change. She then compares the gap with how long the old requirements-plus-design cycle took, when analysts and designers handled the two phases separately.